`invalid_redirect_uri` and `invalid_client` are the two errors named in the Asana plugin's `/asana-setup` command for Claude Code. During setup of Asana's V2 MCP server, `invalid_redirect_uri` signals a redirect or port mismatch, while `invalid_client` signals a wrong client ID or secret. The command instructs Claude, once it has printed the setup steps, to offer help troubleshooting if the user runs into either of them.